**Q: My startup sells an agent that runs on Claude. If I understand this right, we have to apply to be on the Claude Marketplace, and then customers can pay out of what they've already committed to Anthropic?**

That's right. Under Anthropic's September 23, 2026 announcement, a company selling a Claude-powered agent or product applies to list it on the Claude Marketplace. Once it is listed, teams can use a portion of their committed Anthropic spend to buy it. The wording is "a portion," so customers draw on part of their commitment for such purchases. Companies that Anthropic named as examples of sellers of Claude-powered software in the marketplace include CrowdStrike, Cursor, Harvey, Legora, Lovable and Snowflake.